**Reading an older manifest whose documents cannot be reopened**

Older lists of design variants remain readable in the claude-for-manufacturing plugin even if they name a CAD backend that the plugin does not support. The `trade-study-report` skill takes the rows as they stand. It also tells the reader that the backend is unsupported and that, as a result, the document references from it cannot be reopened. The plugin's variant manifest contract applies this handling whenever the `cad_backend` field contains a value that is neither `fusion` nor `none`.